**Worked example: an error chart for a dark surface**

Suppose a user asks for a chart of error counts per service, ranked from highest to lowest, to be placed on a page whose CSS variables set the background to `#0f1419`. The graphing skill of Anthropic's claude-tag-data-viz plugin (repository anthropics/claude-tag-plugins) guides each decision, using its helper kit chartkit, imported as `ck`.

The chart type follows from the data's shape, count and meaning. Ranked categories want horizontal bars. Errors over time would have called for lines or day bars, and a question about correlation would have called for a scatter. An annotated threshold could be added, since the skill treats such features as ordinary code.

Colors come from context. CSS variables count as a design indicator, alongside a tailwind config or brand guidelines, so the destination background goes to the theme:

```python
c = ck.theme(bg="#0f1419")
```

This call sets matplotlib's rcParams and derives foreground colors from the background's luminance, producing a correct dark chart. The result exposes `bg`, `dark`, `text`, `muted`, `grid`, `spine`, `accent`, `secondary`, `series` and `font_css`.

The data concerns errors, so its meaning points to red or amber. `palette(n, base)` supplies n colors: a hex base builds a ramp from one color, a list base is cycled, and no base cycles the default series. Defaults would apply only if nothing could be inferred.

After rendering, the skill has Claude read the PNG back. If service names overlap, labels are hard to read, colors blur together, or the ranking is not evident, Claude is to fix the script and render again before handing the chart over.